**Values of `status` in the tunnel proxy log**

`status` carries the MCP server's response in each `request completed` line logged by `mcp-proxy`, the proxy of a Claude Enterprise MCP tunnel. After a test tool call, read it as follows:

* `200` or `202` at the time of the request shows that the tunnel works.
* `401` is normal before the member has signed in.
* Any other value for the call, or no line for it, means that you need to find where the request failed.